**`--add-dir` and local mounts for network shares (Claude Code)**

`--add-dir` is the launch flag that Windows users pass to read a network share in Claude Code without the prompt that network paths (such as UNC paths) trigger. First map the share to a drive letter, then pass that drive at launch. For a share mapped to `Z:`, run this in PowerShell:

```powershell
claude --add-dir Z:\
```

The macOS and Linux equivalent is a mount: attach the share at a local path, such as a directory under `/mnt` or `/Volumes`, and read the files from that location.